Project setup for Claude Models on Google Cloud (Anthropic managed) is a one-time job that an admin usually does. The steps, listed under "Set up your account" in the docs along with the permissions needed, begin with subscribing in Google Cloud Marketplace and end with copying the workspace ID, a value that starts with `wrkspc_`. The admin then passes that ID on to the developers who will call Claude.